Deep backgrounds in the theme-factory skill's Tech Innovation theme use the hex value `#1e1e1e`, which the palette names Dark Gray. Clean text and contrast come from `#ffffff`, which it names White. Anthropic's anthropics/skills repository on GitHub records these two roles in `skills/theme-factory/themes/tech-innovation.md`, the file that describes Tech Innovation as a bold and modern theme with high-contrast colors.